A report of cost, input, output, cache read and cache creation tokens for every model in a run can be printed from the result messages of a TypeScript Claude Agent SDK `query()` call. The code waits for a message of type `"result"` and walks its `modelUsage` map, one entry per model name. The dollar amount, `costUSD`, suits development insight and approximate budgeting only, because the SDK computes it locally and it can drift from what is billed.

```typescript
if (message.type === "result") {
  for (const [modelName, usage] of Object.entries(message.modelUsage)) {
    console.log(
      modelName,
      usage.costUSD,
      usage.inputTokens,
      usage.outputTokens,
      usage.cacheReadInputTokens,
      usage.cacheCreationInputTokens
    );
  }
}
```